**Claude Team plan and domain claiming**

The Claude Team plan does not include domain claiming, the Enterprise-only feature that moves existing personal Claude accounts on a company domain into an organization. A Team plan admin has two related controls: verifying a domain and blocking the creation of new personal accounts on it. Claiming or migrating accounts that already exist is outside a Team admin's reach. Individuals on a Team plan remain free to migrate their own personal accounts voluntarily.